A platform engineer looks after the bundle of Claude workflows his support department uses. Edits arrive by chat message, nobody is sure which copy is current, and he wants changes reviewed the same way as code.

That bundle is a Claude plugin, a package of skills (task instructions) and connectors (access to tools) distributed to specific teams or a whole organization. Plugins support GitHub sync for version control. The organization connects a private GitHub repo as a plugin marketplace. From then on, changes merge through the normal pull request process and auto-sync to users.

For the engineer, a teammate who wants to improve a ticket-triage skill opens a pull request against the private repo. Once the change is merged, it syncs to the support staff automatically, and he no longer hands out updated copies.